Most teams have implicit red lines for AI but rarely write them down, in the view of Anthropic's ai-governance-legal plugin. So when no registry, policy or tool list exists, its setup does not ask for a formal document the team lacks. Claude instead presents scenarios and has the user call each a yes, a conditional yes or a hard no, building the AI use case registry through conversation. The cold-start-interview skill in the claude-for-legal repository, which sets out this approach, likens the registry to a DPA (data processing agreement) playbook for AI governance.